**The `tools` argument: three keys per entry**

`tools` is the `messages.create` argument through which Anthropic's Python customer support chatbot describes its tools to the Claude API. It is a list, and each entry is a dictionary with three keys. `name` identifies the tool, `description` explains in words what the tool does and returns, and `input_schema` declares the arguments. The insurance example has one entry (schema abridged to one of five properties):

```python
TOOLS = [
    {
        "name": "get_quote",
        "description": "Calculate the insurance quote based on user input. Returned value is per month premium.",
        "input_schema": {
            "type": "object",
            "properties": {
                "make": {"type": "string", "description": "The make of the vehicle."},
            },
            "required": ["make"],
        },
    }
]
```